The `signal` request option in the Anthropic TypeScript SDK accepts an `AbortSignal` and lets you abort a Claude API request. Once the request is aborted, the SDK throws `APIUserAbortError`.

```typescript
const controller = new AbortController();

const pending = client.messages.create(
  {
    max_tokens: 1024,
    messages: [{ role: "user", content: "Hello, Claude" }],
    model: "claude-opus-5-6"
  },
  { signal: controller.signal }
);

controller.abort();
```

A stream returned by `client.messages.stream()` has an `abort()` method of its own, and calling it produces the same error. Code that checks for `APIError` matches this error too.